**Normalizing October 2026 attestation data**

*Some of our stored `changed` rows show `accepted_risk` on both sides. Corrupt data, or can I clean it up?*

The data is valid. On or before October 23, 2026 (UTC), the Compliance API's Activity Feed could record a same-value save of a security control attestation with `action` `changed`. Two things identify such an `org_security_control_attestation_updated` activity: `created_at` falls on or before that day, and `status` equals `previous_status`.

In Python:

```python
same_value_save = (
    activity.get("action") == "changed"
    and activity["created_at"][:10] <= "2026-10-23"
    and activity.get("status") == activity.get("previous_status")
)
```

Matching rows are re-saves, the kind of event that `renewed` otherwise describes, so leave them out when counting real value changes.